Order within a request matters when a Claude Managed Agents session is idle with `stop_reason: requires_action`, meaning it awaits a custom tool result or a tool confirmation. New system-level context gets through only if a tool result event comes before it in that same request. On its own, or paired with a `user.message`, it is refused until the outstanding tool events are resolved. Where async tools are in use, following a `user.message` in the same request is allowed too. These rules govern the `system.message` event.